**Q: I'm on Windows, setting up my Ruby MCP server in Claude for Desktop. Can I put a relative path in `cwd`, or paste the folder path exactly as Windows prints it?**

Neither is correct. The `cwd` field of a Model Context Protocol (MCP) server entry in `claude_desktop_config.json` must be the absolute path to your project directory. To get it, go to that directory and run `cd` in Windows Command Prompt, or `pwd` on macOS/Linux. On Windows the path also needs adjusting for JSON: use double backslashes (`\\`) or forward slashes (`/`).

```json
{
  "mcpServers": {
    "weather": {
      "command": "bundle",
      "args": ["exec", "ruby", "weather.rb"],
      "cwd": "C:\\ABSOLUTE\\PATH\\TO\\PARENT\\FOLDER\\weather"
    }
  }
}
```

Claude for Desktop runs `bundle exec ruby weather.rb` in that directory.